An HR team that wants employee requests triaged, or a compliance team that wants submissions checked against regulatory checklists, can set up its own agent in Asana. Arnab Bose, Chief Product Officer at Asana, gave both cases as examples and said that neither engineers nor technical expertise are needed. Three steps are involved: describing the role, supplying instructions and pointing the agent at the right projects. The result is a custom Asana AI Teammate.